# Annotated request: a system message in `messages` and what happens to it

The fragment below belongs to a `/v1/messages` request on the Claude API for Claude Opus 5.5. A recipe assistant's operator adds an instruction after the conversation has begun.

```json
{
  "model": "claude-opus-5-5",
  "system": "You are a recipe assistant.",
  "messages": [
    {"role": "user", "content": "Suggest a weeknight pasta."},
    {"role": "assistant", "content": "Try spaghetti with garlic and olive oil."},
    {"role": "user", "content": "Give me the full recipe."},
    {"role": "system", "content": "List ingredients before the steps."}
  ]
}
```

**The last entry.** This is a mid-conversation system message. It directly follows a `user` turn and ends the array, which satisfies the placement rules. The top-level `system` field is untouched, so the cached prefix stays the same.

**The endpoint.** The feature's data handling terms apply to a single endpoint, `/v1/messages` with `role: "system"` messages, and this request is an instance of it.

**The path it takes.** The feature is a request-shape capability of the Messages API. The system entry flows through the standard inference path, and nothing is stored server-side after the response.

**Eligibility.** Mid-conversation system messages are eligible for zero data retention (ZDR), with restrictions that apply to Covered Models. They are also eligible for HIPAA. The Covered Models restriction is attached to the ZDR status.

**On another platform.** Claude Opus 5.5 also supports the feature on Amazon Bedrock (bedrock-runtime). There the call has to be made with InvokeModel, since Converse doesn't support mid-conversation system messages.